Users of a spreadsheet add-in type a question into the sidebar, see an empty panel, and click the button again, assuming nothing happened. The complaint concerns the silence before the first visible output from the Claude API.

Several levers address what the user sees while waiting. Streaming shows the response as it arrives. The thinking display is another option, and so is a status line such as "Reading your sheet." A voice product would use a spoken holding phrase in the same role. The developer can also try no thinking up front.

These changes alter how long the wait feels more than how long it is, so total time may move little, and the team should be told so. A display setting can even delay the first text, which makes time to first text worth measuring before and after the change.